**Q: What do I need in hand before I can generate Zoom Video SDK signatures?**

Two things, according to the Video SDK authorization reference in the partner-built Zoom plugin for Claude. The first is a Video SDK Key and Secret, which come from the Zoom Marketplace at marketplace.zoom.us; sign-in is required there. The second is server-side code that creates the signatures, which are JWTs (JSON Web Tokens) used to authenticate users joining video sessions. The Key goes into the token as the `app_key` claim, and the Secret is used to sign the token. Signing has to happen on a server so that the Secret isn't exposed in client code.